**Q: Claude Managed Agents session went idle. Same thing as terminated?**

Don't assume so. A session in Claude Managed Agents has a lifecycle with status transitions, and that lifecycle defines semantics for idle and for terminated. It also has rules for resuming a session.

If your code reacts to session status, read the idle and terminated semantics before you handle the two in one branch. Check the resume rules as well before you write logic that tries to continue an earlier session. The lifecycle, the status transitions and the resume rules are documented together on the Sessions page at `https://platform.claude.com/docs/en/managed-agents/sessions.md`.